**Q: I keep seeing Claude Mythos 5 and Claude Fable 5 announced together. Is Mythos a bigger or differently trained model?**

Neither. Claude Mythos 5 is the same model as Claude Fable 5, and the two match on specifications and on pricing. What separates them is how the model is offered: Claude Mythos 5 is provided for defensive cybersecurity work, to organizations that Anthropic has verified through its verification programs. Anthropic describes Claude Mythos 5 as the "most capable model for cybersecurity and biology research." When you budget or size requests, the Claude Fable 5 numbers carry over unchanged: a 1M-token context window, 128K tokens of maximum output, and $10 input / $50 output per million tokens.